The Taktile connector for Claude has a group of tools for Taktile Agents, the agents that Taktile's listing describes as part of automated decision logic. Three of them concern the agents themselves:

```
agents__create_agent
agents__update_agent
agents__list_agents
```

Six more concern agent versions:

```
agents__create_agent_version
agents__duplicate_agent_version
agents__get_agent_version
agents__update_agent_version
agents__list_agent_versions
agents__list_agent_versions_depending_on_flow
```

All nine appear in the tool list on the connector's Claude marketplace page.